**Was that the subscription where Claude runs?**

A hospital-supply distributor keeps a dozen Azure subscriptions, and its staff use Claude internally to reconcile invoices. An admin picked one to link in Anthropic's Verification Portal. It verified, then reported "No Claude usage found in Microsoft Foundry for this subscription".

The first question is whether the company uses Claude in this particular subscription, so the admin checks that. What follows depends on what is deployed there:

- With no Claude model deployed, deploy one and link again.
- Otherwise, contact the account team.

The Azure setup stays as it is, because access was verified.

These steps apply because the distributor's tool is internal. A company whose own customers use Claude through its product should not link again after a verified but unlinked result, and should contact its account team.